**A file changed while my tool was still executing. When do I tell Claude?**

*My harness logs events chronologically, so the natural thing is to insert a system note the moment it happens: after Claude requests the tool, before the result returns. Okay in the Messages API?*

That slot is invalid. A `role: "system"` message with content that sits between an `assistant` `tool_use` block and the `tool_result` answering it causes a 400 error. Queue the note, send the `user` message holding the `tool_result` blocks, and put the system message after it, ahead of Claude's next turn. On supported models such as Claude Opus 5.6, the tail of `messages` looks like this:

```json
[
  {
    "role": "user",
    "content": [
      { "type": "tool_result", "tool_use_id": "toolu_01", "content": "12 passed, 0 failed" }
    ]
  },
  {
    "role": "system",
    "content": "This app received the following while you were working. utils.py changed on disk."
  }
]
```

The opening sentence helps keep Claude Opus 5.6 from ignoring the text.